**Where is `Plugins.List` for Claude Tag bundles?**

*I assumed I'd call `List` to see a bundle's plugins and `New` to add one, using the Anthropic Go SDK. Neither seems to be there.*

The beta resource `client.Beta.Organization.ClaudeTag.Bundles.Plugins` lists just two methods. `Get` sends GET and `Update` sends POST, and both go to `/v1/organizations/claude_tag/bundles/{bundle_id}/plugins`. Each takes a context, the bundle's ID as a string and its own params struct: `anthropic.BetaOrganizationClaudeTagBundlePluginGetParams` for `Get`, and `anthropic.BetaOrganizationClaudeTagBundlePluginUpdateParams` for `Update`. The result type is the same for both, `*anthropic.BetaClaudeTagBundlePlugins`, returned together with an error.

```go
// query is an anthropic.BetaOrganizationClaudeTagBundlePluginGetParams
plugins, err := client.Beta.Organization.ClaudeTag.Bundles.Plugins.Get(ctx, bundleID, query)

// params is an anthropic.BetaOrganizationClaudeTagBundlePluginUpdateParams
plugins, err = client.Beta.Organization.ClaudeTag.Bundles.Plugins.Update(ctx, bundleID, params)
```

Note that the params type names use the singular `Plugin`, while the return type is plural.